Before scheduling a weekly check of the AI policy, a deputy general counsel at a museum wants to know what document will land on her desk and how it is laid out.

The policy-monitor skill in the ai-governance-legal plugin (GitHub repository anthropics/claude-for-legal) defines a template for its sweep, the scan of saved outputs for policy gaps. The top of the report gives the date, file counts and gap counts:

```markdown
# AI Policy Monitor — Sweep Report

**Date:** [date]
**Outputs scanned:** [N files] | **New since last sweep:** [N files]
**Gaps found:** [N] REQUIRED | [N] ADVISABLE
```

Five sections follow: REQUIRED updates, ADVISABLE updates, No action needed, Use case registry sync and Next steps. "No action needed" lists the scanned outputs with no gaps. "Use case registry sync" suggests entries for use cases approved since the last sweep that aren't yet in the registry.